One feature can be high-risk at a company operating under a consent decree and routine at a company the FTC has never heard of, and an issue that blocks a fintech launch is only an FYI at an ad-tech firm. Anthropic's `product-legal` plugin uses these contrasts to argue that product counsel depends on the company more than other legal practices do. That argument is the stated purpose of its `cold-start-interview` skill in anthropics/claude-for-legal, which learns each company's risk calibration from its own launch review docs.